Claude's Microsoft 365 connector, when linked to a personal Microsoft account (Outlook.com, Hotmail, Live, or MSN), lets Claude search the user's mail and files, draft and send email, manage the calendar, and create or update files in OneDrive. Anthropic's changelog also lists what a personal account doesn't currently include: SharePoint, Teams, shared mailboxes, and inbox rules.